An agent built with the Python Agent SDK may spend tokens in its main loop, in subagents, and in internal calls like compaction and Workflow agents. One field on the final `ResultMessage` accounts for all calls that pass through the query pipeline and breaks them down by model name. It omits certain helper calls made outside the pipeline, such as token-counting requests, and its figures are estimates that shouldn't stand in for an authoritative bill. The field is `model_usage`.

```python
def per_model(message):  # message is a ResultMessage
    for name, entry in (message.model_usage or {}).items():
        print(name, entry["inputTokens"], entry["outputTokens"])
```